**Retrieving analytics, leads, credits and domain status**

Hot leads, analytics, domain status, credits and form questions each give their name to a retrieval tool in one plugin for Claude. In that order, the identifiers are `get_hot_leads`, `get_analytics`, `get_domain_status`, `get_credits` and `get_form_questions`. The plugin that lists these five among its tools is Productised, found in the Claude marketplace on claude.com.